The evidence-sources reference for the breakdown-diagnosis skill, in Anthropic's Claude for Manufacturing plugin, sets a precedence between two kinds of support for a diagnosis. Its wording is: "A manufacturer's stated tolerance beats an inference every time." Tolerances are among the contents of the manufacturer's manual, alongside specified procedures and troubleshooting trees keyed to fault codes, and the rule appears in the reference's guidance on reading that manual.